**Desktop extensions (MCPB) in Anthropic's directory**

Desktop extension listings in Anthropic's directory, the catalog of plugins and connectors people browse inside Claude, are deprecated. A desktop extension (MCPB) is a way of packaging a local MCP server, and the directory no longer accepts local servers in that form. Developers who want to distribute a local MCP server through the directory include it in a plugin bundle, the submission type for a plugin folder from a GitHub repository.